**Q: Our MCP server looks up OAuth PKCE verifiers by session ID, and we also keep a table tying each session to a user. How do those survive without sessions?**

SEP-2567 (created 2026-03-11), which removes sessions from the Model Context Protocol, covers both. For PKCE, your server already passes a correlation value through the OAuth `state` parameter, because the browser callback is not an MCP request and never carried `Mcp-Session-Id`. Put a server-generated nonce in `state` instead of the session ID.

The session-to-user pinning map was a defense against session routing being decoupled from authentication. It is not needed once every request is independently authenticated.

This migration is mostly mechanical, but it is worth a review because auth code is involved.